TypeScript developers calling Claude models numbered 4.6 or lower through the `bedrock-runtime` endpoint on Amazon Bedrock want an Anthropic SDK release from before API version `2026-10-21`. The latest SDK sends that version by default, and these models can answer it with a 400 error. The last major version that predates it is 0, so the install names both package and version: `npm install @anthropic-ai/bedrock-sdk@0`.